Once a customer's traffic has left Enterprise Frontier Safeguards (EFS), a platform that won't serve them with zero data retention (ZDR) takes the eligibility mark off their user profile. Through the API, this uses the same request as removing the mark for ZDR. In the Claude Console, the platform opens the customer's user profile and switches off the setting labeled **EFS eligible**.